**How a Claude Platform on AWS workspace gets its region**

Every workspace on Claude Platform on AWS is bound to a single AWS region, namely the region of the endpoint called to create it. From then on, only that region's endpoint can access it: a workspace created in `us-west-2` is reachable solely through the `us-west-2` endpoint. Usage, quotas, cost, files, batches, and Skills all roll up by workspace, so the Claude Console can present per-region breakdowns.